Helen runs customer support for an online language school. Lessons have been failing to load, the engineers have agreed how serious it is, and she wants to know what comes next and when students might be told.

In the incident-response skill of Anthropic's Engineering plugin, triage is followed by Phase 2, Communicate. It covers drafting an internal status update, drafting customer communication if needed, and setting up a war room and cadence. The war room is where responders coordinate, and the cadence is the rhythm of updates. The customer message is conditional, so Helen's notice to students is drafted only if the incident calls for one.

Phase 3, Mitigate, comes after that. It covers documenting the mitigation steps taken, tracking a timeline of events, and confirming resolution. The final phase, Postmortem, follows once resolution is confirmed.